**Q: A colleague insists Claude's code execution tool has always run Bash. I remember it being Python only. Who's right?**

Your memory matches the launch. The code execution tool arrived in the Claude API in beta on May 22, 2025, and it enabled Claude to run Python code in a secure, sandboxed environment. Files uploaded through the Files API, which launched in beta the same day, could be referenced in it.

Your colleague is describing a later version. On September 2, 2025, Anthropic launched v2 of the code execution tool in beta. It replaced the original Python-only tool with Bash command execution and direct file manipulation capabilities, including writing code in other languages.